On call late one evening, a site reliability engineer named Jonas gets an ID beginning with `rvn_` and a request to check what Anthropic wrote to the company. He has a terminal open and no wish to write a program for a single lookup.

One curl command does it. The ID belongs to a compliance review notice, a message from Anthropic to an organization about its review cases or about the organization as a whole. The beta Get Review Notice endpoint of the Claude API reads it. Jonas sets `NOTICE_ID` to the ID and `ANTHROPIC_API_KEY` to an Admin API key with the `read:compliance_review_cases` scope, which can make this call:

```bash
curl https://api.anthropic.com/v1/compliance/review/notices/$NOTICE_ID \
    -H 'anthropic-version: 2026-10-21' \
    -H "Authorization: Bearer $ANTHROPIC_API_KEY"
```

A 200 response contains the notice as JSON. A 404 means either that the notice doesn't exist or that his key can't list it.